Monday mornings are Yusuf's calling hours at a staffing software company, yet he loses the first of them to research and sometimes reads up on a prospect who is already on hold. He wants the background waiting when he sits down.

A scheduled task in Claude Cowork gets the briefs ready before each prospecting block. Yusuf can ask Claude to set one up, or open Scheduled in the sidebar. Using /account-research, the Sales plugin skill that he has customized to research accounts his way, he writes:

```
Set up a scheduled task for every Monday at 7am: run /account-research on the next five accounts in my target list and write each brief to the matching folder under Accounts.
```

Every Monday at 7:00 AM the task runs the skill on the next five accounts in his target list and writes each brief to its account folder.